**Passing `workspaceID:` to `create()` with a key that spans workspaces**

In the Claude API PHP SDK, `workspaceID:` tells an individual `create()` call which workspace it belongs to. It is meant for API keys that aren't scoped to one workspace, and when it is the chosen method, it goes on each `create()` call.

```php
$message = $client->messages->create(
    model: 'claude-opus-5-6',
    maxTokens: 1024,
    messages: [['role' => 'user', 'content' => 'Hello']],
    workspaceID: 'wrkspc_...',
);
```

If the client also has a middleware that sets the `anthropic-workspace-id` header for all requests, the value given in `workspaceID:` wins for that call.